"Is this client still covered?" an account manager at a survey-analysis platform asks. The developer on duty sends a test prompt under the client's profile, gets a normal answer and is ready to reply yes.

That test proves nothing about zero data retention (ZDR) on Claude Platform. Anthropic can decline or withdraw ZDR for a customer that the platform marked as eligible, and the workspace for ZDR traffic might still serve the customer with no error. The place to look is the customer's status in `programs.efs.status` (`Programs.Efs.Status` in C# and Go), which ZDR uses because it shares its mark with Enterprise Frontier Safeguards (EFS). Track that status on a schedule, not only when someone asks.

Even the status doesn't show every refusal. Whenever Anthropic tells the platform to stop ZDR for a customer, the platform stops it, whatever the field says.